**To change an existing clinical note through Zoom's Healthcare API, I send a PUT to the note's URL, right? And is reading one note a different path?**

The method is PATCH, not PUT, and reading uses the same path. The healthcare reference in the partner-built Zoom plugin for Claude lists two operations on the path that holds a note's ID:

```
GET   /clinical_notes/notes/{noteId}   GetaClinicalNote
PATCH /clinical_notes/notes/{noteId}   UpdateClinicalNote
```

The GET, summarized as "Get a Clinical Note", returns a single note and has the operation ID `GetaClinicalNote`. The PATCH, summarized as "Update a Clinical Note", has the operation ID `UpdateClinicalNote`. Replace `{noteId}` with the ID of the note in both cases. No PUT operation appears in the plugin's inventory.